**No "Share" button on my skill in Claude. Enterprise plan. Why?**

Most likely an owner hasn't enabled sharing. In Claude Team and Enterprise organizations, the Share with organization toggle and the Share with groups toggle are both off by default. The "Share" button appears on a skill only after an owner goes to Organization settings > Skills and enables at least one of the sharing toggles.

Two other conditions can apply. If your organization uses custom roles, your role must also have the Share skills with groups capability. If it has HIPAA readiness or another regulated configuration, skills and skill sharing start off until an admin enables them. Your organization owner is the person to ask.